**The check kinds of clinical-note-extract compared**

In the clinical-note-extract skill from Anthropic's anthropics/healthcare repository, a schema field is written `{desc, finding?, check?}`. The `desc` part describes the target in the note's own terms, and `finding: true` asks for the assertion to be classified. The `check` part is an open-ended object, `{kind, ...params}`, and the validation step dispatches on `check.kind`. Claude is told to get the user's confirmation of the schema before extraction begins.

| `check.kind` | What validation does | What it attaches |
|---|---|---|
| `terminology` | Looks the value up through the connector that answers to `check.via` | `{code, code_status, display}` |
| `range` | Compares `value` with `[min, max]` and `unit` with `check.unit` | `range_flag` |
| `date` | Confirms that `value` parses as a date | `date_ok` |
| `pattern`, `enum` | Matches the value | `check_ok` |
| other kind, or no `check` | No further test | nothing |

Terminology is the kind that depends on a connector. Before any lookup, the `(check.via, value)` pairs are deduplicated across all records. When no connector answers to a given `via`, the field receives `code_status: "unvalidated"` and the report names it.

One standard of trust covers every row of the table. A field counts as trustworthy when `span_verified` holds, meaning that its cited passage was found verbatim in the note, and its check passed if it has one. The set of kinds can grow: a new kind needs one more branch in the validation step, and nothing upstream changes.